**Q: Any keys for tidying the agent view list? I want to pin one session, rename another and hide a group.**

Claude Code's agent view has a key for each, working within a group:

| Key | Action |
| :- | :- |
| `Ctrl+T` | Pins a session to the top and keeps its process running while idle |
| `Shift+↑` / `Shift+↓` | Reorders sessions |
| `Ctrl+R` | Renames a session |
| `Enter` on a group header | Collapses the group |

Collapsing has one exception: while a filter such as `s:working` is active in the dispatch input, every group stays expanded. Pinning also does more than change position, since it affects the idle process. Agent view is in research preview, so these shortcuts may change.